**If I let the API discard bad thinking instead of failing, is that loss invisible to me?**

It's reported in the response. When `thinking.block_binding.prefix_mismatch_behavior` is `"drop_block"` (beta header `thinking-binding-controls-2026-08-01`), the Claude API lists every dropped thinking block in `input_transformations`, each with `reason: "prefix_binding_mismatch"`. That reason refers to the prefix check, in which models with preserved thinking, such as Claude Fable 5.1, verify thinking against the conversation that produced it.

Look at each entry's `path`. One that lands in a turn you kept after compaction (beta) means a condition wasn't met for that turn's thinking: a compaction ran on a model without preserved thinking, the kept turns weren't sent unchanged directly after the summarized messages, or `system` or `tools` changed. On Claude Sonnet 5.5 and Claude Haiku 5.5, the setting works only with adaptive thinking.